**Worked example: finding the Ruby SDK version for a Managed Agents project**

A team plans a Claude Managed Agents system in Ruby and lists six requirements. Each one maps to the Anthropic Ruby SDK release that added it.

1. *Several agents working with outcomes.* Multiagents, outcomes, webhooks and vault validation arrived in 1.39.0 (2026-05-06).
2. *Deployments.* Version 1.48.0 (2026-06-09) added them, with environment variable credentials.
3. *Webhook events for those deployments.* These came later than webhooks themselves. Agent and deployment webhook events were part of 1.53.0 (2026-06-30), as were event delta streaming, agent overrides, reverse pagination and vault credential injection scoping.
4. *Memory.* The public beta dates from 1.36.0 (2026-04-23), and the `agent-memory-2026-07-22` beta header from 1.55.0 (2026-07-02).
5. *Authentication through Workload Identity Federation.* Version 1.37.0 (2026-05-04) added it, plus interactive OAuth, auth profiles and setting headers via environment. Targeting a workspace for OIDC (OpenID Connect) federation token exchange came in 1.38.0 (2026-05-05).
6. *Model effort for agents.* It was added in 1.57.0 (2026-07-22), with initial session events and threads delta streaming.

The highest version so far is 1.57.0. The team then adds session budgets, which arrived in 1.61.0 (2026-08-07) with the advisor tool, pinned inference location and skills auto-loading from GitHub. A beta advisor tool had first appeared in 1.32.0 (2026-04-09), but that version predates everything else on the list. The answer is 1.61.0.